A perfect Mean Reciprocal Rank of 1.00 at the 10-question mark had dropped to 0.88 by question 50 in a recorded evaluation from the July 2024 Claude Cookbook guide to retrieval augmented generation. Over the same span precision went from 0.50 to 0.44 and recall from 0.80 to 0.70, so the early partial results were higher than the later ones. The recording was made with Claude 3 Haiku for generation and Claude 3.5 Sonnet as judge. The numbers are the running averages of the Level 3 retrieval evaluation, which tested summary indexing with re-ranking.